Member `tool_use` blocks, each requesting one action from Claude's browser use tool, can arrive several to a response, and a text block may come before them. In this `content` array from `claude-opus-5-6`, the executor (the application code that drives the browser) runs `navigate` and then `read_page`:

```json
[
  {
    "type": "text",
    "text": "I'll open the documentation and read the page to find the getting-started instructions."
  },
  {
    "type": "tool_use",
    "id": "toolu_01NRLabsLyVHZPKxbKvkfSMn",
    "name": "navigate",
    "toolset_name": "browser",
    "input": { "url": "https://example.com/docs" }
  },
  {
    "type": "tool_use",
    "id": "toolu_01UvHU5cDyTZ2vXKf5wCkPqR",
    "name": "read_page",
    "toolset_name": "browser",
    "input": { "filter": "interactive" }
  }
]
```